Running a tool on partial input is possible in both old and current Claude SDK releases, through different paths. A streamed turn's final message can end in a `tool_use` block that was never completed. Older versions of the tool runner (beta) can execute it, so the SDK should be updated. An update leaves other paths open, so code should confirm `stop_reason: "tool_use"` before using them. Those paths are calling `generate_tool_call_response()` / `generateToolResponse()`, and adding the turn with `pushMessages()` or `setMessagesParams()`.